**Code execution tool and bash tool, side by side**

The code execution tool and the bash tool both let Claude run commands through the Claude API, but in different places. Code execution is a server tool: Python and Bash code runs in a sandboxed container on Anthropic's infrastructure, for analyzing data and generating files. Bash is a client tool: it executes shell commands in a persistent session that maintains state, and your application runs each call and returns a `tool_result` block holding the outcome.